Daniel supports IT at a mid-sized insurance broker. Some staff work in Claude.ai, some in Claude Code and some through Claude Tag, and he wants a daily picture of each person's activity in each product. He asks whether one record type covers them all.

The Claude API's beta organization Analytics API defines a separate metrics object for each of these products, and each one covers a given day:

- `BetaAnalyticsChatMetrics` holds Claude.ai activity metrics for a single user.
- `BetaAnalyticsClaudeCodeMetrics` holds Claude Code activity metrics for a single user.
- `BetaAnalyticsClaudeTagMetrics` holds Claude Tag activity metrics for a single linked user.

The word "Chat" in the first name refers to Claude.ai activity. The third object differs in scope, since it is defined for a linked user. Daniel handles the three objects separately and labels his Claude Tag column as covering linked users.